Your write can overwrite a teammate's edit in the beta Claude Tag API, which serves Claude Enterprise organizations only. If they change a setting or a Bundle's instructions after you read it and before you write, your value replaces theirs, since requests accept no precondition and the later write wins. The outcome differs when their change lands while your request is still running: in that case your request can fail with a `409` conflict error.